Priya runs IT reporting at a logistics firm on a Claude Enterprise plan. Some members have Cowork's features switched on inside claude.ai chat, and she wants to see how connectors were used in that mode, with conversations and Cowork sessions shown separately.

The Get Connector Usage endpoint (`GET /v1/organizations/analytics/connectors`), called with an API key that has the `read:analytics` scope, answers this through the `chat_cowork_unified_metrics` object on each row. The mode is called Chat and Cowork unified. The object holds `chat`, for the connector's use in chat conversations, and `sessions`, for its use in Cowork sessions. Both parts count only activity recorded while members had that mode turned on.

```json
"chat_cowork_unified_metrics": {
  "chat": { "distinct_conversation_connector_used_count": 0 },
  "sessions": { "distinct_session_connector_used_count": 0 }
}
```

Where Chat and Cowork unified is not available, the response omits the object, so Priya's parser has to tolerate its absence.